Scenario preparation is a prompting method that helps Claude avoid breaking character in role-based applications. The developer provides, in the prompts, a list of common scenarios and the response expected for each. This is said to "train" Claude to handle diverse situations while remaining in role. The word carries quotation marks because the effect comes from text included in the prompt. The method pairs with a system prompt that defines the role and personality.